The Zoom plugin's guide "SDK Wrappers and GUI Integration", in Anthropic's knowledge-work-plugins repository, pairs each platform with a way of integrating the C++ Zoom SDKs. Windows gets a C++/CLI wrapper exposed to C#, intended for WPF, WinForms and .NET apps. Linux appears twice: native C++ is listed for Qt and GTK desktop apps, and direct C++ is listed for headless bots and server-side use.